**So I sent Anthropic a privacy request about my personal data in its training data, and honestly I'm not happy with how it was handled. Is that the end of the road?**

It doesn't have to be. If you feel Anthropic has not adequately addressed your privacy rights request, you have the right to lodge a complaint with your local supervisory authority. Keep in mind that Anthropic may decline a request when it has a lawful reason, for example a public interest in the information staying available, because privacy rights are not absolute. Anthropic notes this complaint right in its privacy guidance for consumer products such as Claude Free, Pro and Max.